**Q: I'm fairly sure Research Report Writer only works if I hand it my own links. Is that right? I don't always have a reading list ready.**

No, supplying links is optional. The listing for the Research Report Writer plugin in the Claude marketplace says that Claude either takes your links or finds sources itself. From there, the listing describes three more steps. Claude reads the text of the most important PDFs and web pages, it shows where those sources disagree, and it lists what it could not read. Note the wording on coverage: the listing promises reading of the "most important" PDFs and web pages, and it allows that some material may be unreadable, in which case Claude lists that material for you.